**The MCP server we want to roll out supports OAuth. How do I get each person to log in as themselves from Claude Desktop 3P?**

Open the **Connectors** page in the Enterprise Admin Console, under **Organization settings > Desktop 3P**, and set **OAuth** for that server. Choose either **Auto-register (dynamic client registration)** or **Bring your own client**. After that, each user signs in through the browser.

This applies only to MCP servers that support OAuth. Whether a server also needs a client secret depends on the server. If it needs a confidential OAuth client secret, supply it from a script on each device and enter the script's path in **Client secret helper script**.